On a travel-booking chat, Owen cares more about the customer getting an answer than about a discount. His retries after a refusal sometimes arrive too late for the credit and fail with a 400, so he wrote a third attempt that strips the credit code out.

The beta Claude Messages API offers a setting for this. The object form of `fallback_credit_token`, which requires the header `anthropic-beta: fallback-credit-2026-07-01`, has a `mode`. With `strict`, the default, a failing redemption is a 400 and the retry is not served. With `best_effort`, the retry is served either way: after a token-layer failure it proceeds at normal price, and the outcome is reported in the response's `usage.fallback_credit`.

```json
{"fallback_credit_token": {"token": "TOKEN_FROM_STOP_DETAILS", "mode": "best_effort"}}
```

Two failures stay hard in both modes: a malformed token, and combining `fallback_credit_token` with `fallbacks`.